An engineering manager looks at his sprint board and sees ticket after ticket for patching, reformatting and filtering what the language model returns. Feature work keeps slipping, and he wonders whether a different model would change the balance.

Attention's engineers reported that kind of shift. Attention builds AI agents for sales teams and integrated Claude Haiku, Sonnet and Opus. In Anthropic's case study, the engineers said they spent significantly less time writing code to clean up AI outputs and more time building new capabilities. The reason given is Claude's steerability, meaning how well it can be directed by instructions, along with its handling of complex instructions. The case study lists this among Attention's results as engineering time shifting from output cleanup to new feature development, and says it had a direct impact on Attention's development velocity. The account is the engineers' own.